Kitchen managers count stock with an assistant on Claude Sonnet 5.5, reading off shelves quickly until a delivery pulls them away for 15 minutes. That happens once or twice in twenty turns, and the developer wants the cheapest way to bridge it.

Keep-alive requests fit: minimal requests, sent with `max_tokens: 1` in Anthropic's measurements, that refresh the 5-minute prompt cache on the Claude API so the stored prefix survives the gap. On Anthropic's triage job with Claude Sonnet 5.5 and pauses of 6 to 32 minutes, they cost 13% to 20% less than the 1-hour cache setting across three runs with 5% of turns paused, and 3% to 10% less with 10% paused. The ordering flips when waits are constant: with a pause of 6 minutes or more before every turn, the 1-hour setting was cheaper.